**When an OAuth error never reaches the app's callback**

If an authorization request in Claude Platform OAuth (beta) fails and the browser never comes back to the app, one thing to check is whether the callback address was registered. `auth.claude.com` won't redirect, even to report an error, unless `redirect_uri` matches a URI registered on the app. Registered addresses have format limits as well. Fragments are never allowed, and plain HTTP works only for local development on `localhost`, `127.0.0.1`, or `[::1]`; every other redirect URI needs HTTPS.